`max`, the top level of the effort parameter for token spending, frequently fails to repay its cost. On Claude Fable 5.2 and Claude Mythos 5.2 it runs slower and costs more than `xhigh`, often for only a small gain, so it is best kept for measuring the model's ceiling or for the rare task where time and tokens don't matter. On Claude Sonnet 5.6 it can consume many more tokens with no gain, which is why `high` and `xhigh` come first when `medium` falls short.